The `session.receive` hook of a Claude Code mod, which observes messages arriving for the session, does not see every one of them. It doesn't fire for a message that the session's inbound controls refuse on arrival. It does fire for a message held for your approval, which reaches the hook first, so a mod can read text you haven't approved yet. When the message isn't delivered, the hook's `next(e)` call rejects.